**Briefing for the reviewing attorney: what to expect in a /demand-draft letter**

A draft produced by the /demand-draft skill (litigation-legal plugin, Anthropic's claude-for-legal repository) is meant for attorney review before sending. Four of the skill's instructions to Claude shape what the reviewer will see.

**Form.** Claude first checks the seed-doc table under Demand-letter practice in `~/.claude/plugins/config/claude-for-legal/litigation-legal/CLAUDE.md`. When a seed doc, a pattern document for the intake's demand type, has been provided, it is the template. The draft should then mirror its structure, tone, signature block, privilege markings and usual ordering of sections.

**Style.** The drafting rules prefer specifics to adjectives. The skill's own contrast is that "On March 14, 2026, you sent X" beats "You repeatedly and improperly sent X." Its stated reason is that adjectives reveal the facts are thin.

**Placeholders.** Each factual assertion must trace to a document, a date or a witness. Claims that cannot yet be verified carry `[VERIFY: specific claim]`. Legal authority appears as `[CITE: statute/section/case]`, because Claude is told not to invent citations. Authorities that the user supplied in the intake are to be used faithfully.

**Settlement posture.** Where the intake recorded that the letter has no settlement-communication protection in the forum, the draft should hold no offer to compromise, no "without prejudice" framing, and no wording that could be characterized as a settlement communication. The skill warns that such protection comes from conduct and context, so adding a label does not by itself supply it.